**How to Run a Retro on Claude Whiteboards**

Claude Whiteboards, announced in beta on November 10, 2026, gives a team and Claude one shared board for brainstorming. A retro, short for retrospective, is a meeting in which a team looks back on its work. These steps show how one runs on a board.

1. **Confirm that the feature is on.** On a Team plan, Claude Whiteboards is on by default. On an Enterprise plan, it stays off until an admin turns it on in Organization settings > Artifacts.

2. **Collect the notes.** Everyone in the retro adds their own notes to the shared board.

3. **Have Claude sort them.** Claude can group the notes by theme.

4. **Ask about a single area when needed.** To question Claude about one part of the board, drag a box around that part. A cluster of notes on one theme could be selected this way.

5. **Get action items drafted.** Claude can draft each person's action items.

6. **Choose where the board goes next.** At the end of the session, Claude can turn the board into a doc or a deck. A team that wants to keep working on the board can take it into Lucid, Miro, or Vani by Zoho and continue there.